**Why UI data outlasts a session in the email agent demo**

Expenses recorded during one session of the email agent demo should still be there in the next. The design proposed for this demo, which lives in the `anthropics/claude-agent-sdk-demos` repository, achieves that by keeping such data in the database as UI state, which actions and listeners write through the TypeScript `uiState` interface. State that survives across sessions is the benefit that the UI State and Components Specification names persistence.

```typescript
uiState: {
  get<T>(stateId: string): Promise<T | null>;
  set<T>(stateId: string, data: T): Promise<void>;
};
```